**How to check whether an eligibility list has a new version (Claude API, curl)**

A platform that holds one version of an eligibility list can find out with a single request whether Anthropic has published a newer one. The tool is the Claude API's beta endpoint `GET /v1/user_profiles/eligibility_lists`, which is open only to platforms that Anthropic has approved for it.

1. Keep the `id` of the version you hold. It starts with `elst_`, and every version of a list receives a new one.
2. Request only the newest version. Results are ordered newest first, so `limit=1` returns exactly that one. Without `limit`, the endpoint returns up to 20 versions; the parameter accepts values from 1 to 1000.

```bash
curl -G https://api.anthropic.com/v1/user_profiles/eligibility_lists \
    -H 'anthropic-version: 2026-10-21' \
    -H 'anthropic-beta: platform-efs-attestation-2026-11-05' \
    -H "Authorization: Bearer $ANTHROPIC_API_KEY" \
    -d 'policy=efs_edc_20261119' \
    -d 'limit=1'
```

   The `-G` flag makes curl send the `-d` values as query parameters on a GET request. Replace `efs_edc_20261119` with the policy attestation key that names your list.

3. Read the first entry of the `data` array, which is a `BetaEligibilityList` object, and compare its `id` with the stored one. Equal values mean that you already hold the newest version. A different value means that the newest version has changed.

The same object carries four other fields. `created_at` gives the publication time in RFC 3339 format, `policy` gives the key of the list, `file` gives the length and hash of the version's file, and `type` is always `eligibility_list`.